**How to check your skills against Claude Code 2.1.304**

Claude Code 2.1.304 changed several rules for skills, including the hooks they register and the `allowed-tools` they declare. These steps go through them in order.

1. **Total the hooks by source.** A source is a repo, your own folder, or a plugin. All the skills of one source together can register at most 1,024 hooks and 16,384 matcher characters per session.

2. **Find out which hook policy applies.** Under a policy that allows hooks from plugins only, a skill used in the main conversation whose hooks are kept out loses its `allowed-tools` as well.

3. **Reload after editing.** Run `/reload-skills`. As of this version it sends Claude only the skills that are new or changed.

4. **Know what compaction does.** When a conversation is compacted into a summary, Claude is sent the skill list again afterwards. Press Ctrl+O to open the transcript view, where the compaction summary now includes the names of the tools called earlier.

5. **Note the two changes to the `/claude-api` skill.** On Claude Platform on AWS it now uses the `ant` CLI, where it used to fall back to the SDK or curl. It also gained this command:

```
/claude-api managed-agents-secure
```

The command compares a Managed Agents agent's settings with Anthropic's published security guide, and it makes no changes while doing so.